**Q: Which values does `anthropic_beta_workspace` give back that I can't set myself?**

A: The `anthropic_beta_workspace` resource in the Anthropic Terraform provider (`anthropics/anthropic`) has four read-only attributes, and all four are of type String:

- `id` is the ID of the Workspace.
- `created_at` is an RFC 3339 datetime string that says when the Workspace was created.
- `archived_at` is an RFC 3339 datetime string that says when the Workspace was archived. It is `null` if the Workspace is not archived.
- `compartment_id` identifies the Workspace's encryption compartment, which matters when you set up a customer-managed encryption key (CMEK).

The resource manages the same workspace as `anthropic_workspace` and adds the arguments that are still in beta.